nCino Mortgage Admin MCP, the plugin that lets administrators manage nCino Mortgage users from Claude, carries a three-part security description in its Claude marketplace listing. The plugin is said to be secured with OAuth 2.0 and PKCE, to be permission-aware, and to be fully audited. The same listing says that every action runs against the user's existing permissions and is written to the audit trail.